`allowed_callers` can be left off a Claude API tool definition, and its absence has a defined meaning: the default is `"direct"`, so the model calls the tool itself in a `tool_use` block. Omitting the property is therefore the same as writing:

```json
"allowed_callers": ["direct"]
```

The array exists to restrict which callers can call a tool, and it is the place to list a code execution caller when sandbox code needs access. It isn't available on `mcp_toolset`, the MCP connector's entry, and the wait tool (`wait_20261101`) returns a 400 error for it.